A customer success manager walks into morning calls underprepared and ends the day with a pile of follow-ups she never gets to. Both ends of her calendar need help.

Jared Sires built two Claude skills for his sales work at Anthropic that cover these moments, described in Anthropic's June 5, 2026 article. The daily brief skill runs each morning: it reads his calendar, runs a web search on whoever he is meeting, and produces talking points before the first call. It reaches Google Calendar and CRM data through MCP servers, which supply relevant information about each customer. The daily recap skill runs at the end of the day, pulling from Google Docs and meeting notes to draft follow-up emails. "You couple those together and you get Claude managing your daily tasks, which essentially becomes an agent," Sires said.